**Firebase plugin for Claude Code: capabilities compared with their example prompts**

The Firebase plugin's listing in the Claude plugin marketplace names a set of key capabilities and, separately, five example prompts. Firebase tools become available to Claude Code automatically once the plugin is installed, and a user invokes them by writing an ordinary sentence. The table pairs each capability with the listing's matching example where one exists.

| Firebase service | What the plugin does | Example prompt in the listing |
|---|---|---|
| Firestore | Document get, delete and query | "Query all users from my Firestore collection" |
| Realtime Database | Read and write | None given |
| Authentication | User authentication management | None given |
| Cloud Functions | Log retrieval | "Show me the latest Cloud Functions logs" |
| Cloud Messaging | Sending notifications | "Send a test notification via Cloud Messaging" |
| Remote Config | Template management | None given |
| Crashlytics | Issue tracking | "Get the Crashlytics issues from the last 24 hours" |

The fifth example, "Deploy my Firebase hosting configuration", concerns hosting and has no row above.

The two database rows differ in their listed operations. Firestore support is described at the level of documents, with three operations (get, delete, query), and Realtime Database support is described as read and write. Three capabilities, namely Realtime Database operations, authentication management and Remote Config template management, appear among the key capabilities without a sample prompt of their own.